**Q: If I ask the AI Lawyer plugin for Claude to look over a contract, I assume it just summarizes the text and doesn't point out gaps. Correct?**

That assumption undersells it. The plugin's contract-review skill reviews a contract or other legal document kept in AI Lawyer and reports three things: what the document says, what is unusual in it, and what is missing from it. Gaps are therefore part of the report. The Claude marketplace listing says to use contract-review when the user asks to review, check, summarize or explain such a document, so a request for a summary is one of several that call for it. Note the condition on location: the skill is described as working on documents kept in AI Lawyer.